The Compliance API is Anthropic's recommended way to retrieve session content, and its session endpoints are available to Claude Enterprise organizations. Alternatives based on OpenTelemetry exist for two products: Cowork has its OpenTelemetry logging, and Claude Code has Claude Code monitoring. Those alternatives push data to an OTLP collector that the organization runs, whereas the Compliance API is queried and exported over HTTPS.